**Q: I'm new to plugins and about to add Finance Toolkit to Claude. Will I be signing in over and over, and does the plugin's server hold on to my key?**

According to the Finance Toolkit listing in the Claude marketplace, the answer to both parts is no. Users authenticate once, and they do so via OAuth, which is the authorization method the listing names. The listing also states that "no key is stored on the server." The key involved in using this plugin is a Financial Modeling Prep API key, which Finance Toolkit requires for access to 30+ years of financial data. Both the one-time authentication and the absence of server-side key storage are claims made by the listing.